The `anthropic-beta` header enables experimental Claude API features, and the beta feature name placed in it must match the documented name exactly. Names typically look like `feature-name-YYYY-MM-DD`, but that pattern describes what is usual and is no recipe for building a name. Each feature's documentation states the precise string to send. For context editing, that string is `context-management-2025-06-27`:

```http
anthropic-beta: context-management-2025-06-27
```